**Q: The Quick Entry hotkey for Claude Desktop worked when I was on X11. I've switched my session to Wayland and it does nothing now. Is Wayland unsupported?**

Wayland isn't ruled out, but it comes with a condition. In the Linux beta of the Claude desktop app, the Quick Entry global hotkey works on X11. On native Wayland, it depends on the GlobalShortcuts portal from your desktop environment.

So check whether your desktop environment provides the GlobalShortcuts portal. Without it, the hotkey's requirement on native Wayland isn't met, and an X11 session is where the hotkey works without needing that portal.